**Q: A teammate mentioned PR Steward. What is it, in plain terms?**

PR Steward is an agent that works on your team's open GitHub pull requests. It pushes commits that address review feedback, and it attempts to fix failing checks and resolve merge conflicts. The idea is that you open a pull request and start on your next change, while PR Steward handles the failing checks, conflicts, and review comments that arrive afterward. Check fixes and conflict resolution are attempts, so a failing check or a conflict may still need your attention. PR Steward is in public beta and is offered on Claude's Team and Enterprise plans.